**How does Claude for Manufacturing draw the map of our shop floor? Is it an uploaded picture?**

It's code, not a picture. The plugin's artifact style guide describes the floor schematic as the plant's floor redrawn as one inline SVG, built in code with the numbers baked in. Its `viewBox` comes from the layout's `Aspect`, and it renders at `width: 100%` inside an `overflow-x: auto` wrapper:

```html
<div class="floor-scroll"><svg viewBox="0 0 1600 1000" role="img" aria-label="Fairview floor view">…</svg></div>
```

The style guide covers its appearance, but the schematic's rules and states live elsewhere, in the daily-production-report skill's `reference/floor-schematic.md`.